BlockchainQuery, a Claude marketplace plugin for real-time blockchain data, lists six tools for the Cosmos protocol. The plugin's Cosmos support includes Osmosis, Pocket, Akash and 10+ more networks. The listed tools are:

```
cosmos_get_balance
cosmos_get_staking
cosmos_get_validators
cosmos_get_transaction
cosmos_get_governance
cosmos_get_block
```

Every one of these names opens with the `cosmos_get_` prefix, and the plugin requires no API keys or authentication.